**Is a pass-rate move from 70% to 76% real?**

A six-point rise in a Claude app's pass-rate may be nothing more than chance, depending on how many graded runs produced it. To judge, multiply the case count by the repetitions per case, take the square root, and divide one by the result. An eval of 25 cases repeated twice yields about ±14 points, which is far wider than six. This quantity, approximately `1/sqrt(n·reps)` with `n` cases and `reps` repetitions each, is the eval's noise floor.